The trade-study-report skill in Anthropic's Claude for Manufacturing plugin checks criterion weights before it computes anything. Weights, which express how much each criterion in a trade-study matrix matters, must sum to 100. Where they don't, the skill tells Claude to "report it and stop — do not normalize silently," showing the total and asking the user. Its reasoning is that a total such as 94 or 108 is either a typo or an intentional statement that something was left out, so rescaling without saying so picks an answer to a question nobody asked.